**A rollout script can't find its method**

Noor manages add-ons for her company's Claude users with a PHP script built on preview calls. After an upgrade, the line that writes an add-on's installation setting fails, and her request logs no longer show the header she used to see.

Both are results of version 1.21.0 of the Anthropic PHP SDK (2026-12-14), which added support for plugins and plugin marketplaces outside beta. The beta plugins methods stopped sending the `ce-plugins-2026-09-01` beta header because the API no longer needs it, so its absence is expected. The beta method that writes a plugin's installation setting was renamed from `set` to `update`, the name it has outside beta.

Noor replaces `set` with `update` on that line. She can also move the script to the plugins support outside beta, where the method carries the same name.